An earnings update needs the real documents of the quarter that was just reported, not figures remembered from training data. For that reason Claude is instructed to search for the materials and access them directly after confirming which quarter is the latest. Some of them are required (primary), some are collected only if available (supplemental), and some serve for comparison (reference). This three-way grouping is set out in Step 2 (Gather Earnings Materials) of the earnings-analysis skill's workflow, part of the earnings-reviewer plugin in Anthropic's `anthropics/financial-services` repository on GitHub.